**Ready** and **Needs certificate** are two labels that an MCP tunnel's page in claude.ai can show in Claude Enterprise. **Ready** does not show whether the tunnel client is connected, so that connection needs a check of its own when a connector fails. **Needs certificate** has a direct effect on traffic: for as long as the page displays it, Claude sends no requests to the tunnel.